The "treat that answer as done" lines are two sentences that Anthropic offers for chat system prompts on Claude Opus 5.5. They instruct the model to regard an earlier answer as finished and to concentrate its thinking on the new message. On Claude Fable 5.2, Anthropic's testing at `high` effort showed two effects: less thinking on follow-up questions, and a much lower likelihood that the model would point out mistakes in its earlier answers.